**Q: How do I fetch the tools an MCP server has, in Python?**

Add a `list_tools()` method to your custom Model Context Protocol (MCP) client class, the class that wraps the Client Session from the MCP Python SDK. The session is the connection to the MCP server, and it has a built-in `list_tools()` function:

```python
async def list_tools(self) -> list[types.Tool]:
    result = await self.session().list_tools()
    return result.tools
```

The method accesses the session through `self.session()`, awaits the built-in call, and returns the `tools` attribute of the result instead of the whole result object. The caller therefore receives a `list[types.Tool]` with all the tools available on the server, which the application then sends to Claude. This version comes from the Claude Academy course "Building with the Claude API".